A team that must get a perfect answer on the first attempt 100% of the time is advised not to rely on one agent alone. Coordinating several specialized agents in a multi-agent architecture is the recommended route to top accuracy or to handling complex problems. There is a question to ask first, though: could the existing agent reach the required accuracy more efficiently if it were given specialized skills, meaning modular packages of domain knowledge and workflows? Both the warning and the question appear in Anthropic's guide "Building Effective AI Agents."